Device-Specific Regulatory Research is a conditional part of the research step in the Clinical Trial Protocol skill, found in Anthropic's anthropics/healthcare repository. It runs only if `intervention_type` in the intervention metadata is "device". The device workflow opens with Step 2A.1, Device Classification, and continues to Step 2A.2, Pathway Decision, which picks the research track based on the class that was found.